Each Claude Platform on AWS sign-up produces a brand-new Anthropic organization that is tied to the AWS account used. The company's other Anthropic organizations remain separate from it, and that includes a Claude Enterprise organization (a claude.ai plan) procured through AWS Marketplace. No API keys, workspaces, or Claude Console settings are brought across from an existing organization. You rebuild access and configuration yourself: create workspaces in the new organization and switch applications to Claude Platform on AWS authentication.